**Where project names come from**

The Claude Enterprise Analytics API supplies the project names that a Usage and Cost Analytics API report leaves out. A report grouped by project (beta, for Claude Enterprise organizations with access to project tags) identifies each claude.ai project only by an ID, such as `claude_proj_01KGp4eZNug9ri4kE35RSppq`. Getting the name takes a second call, to the endpoint that fits the ID. That call is authenticated with the same Analytics API key that requested the report.